**Q: I assume the RSVPify connector for Claude only exposes a subset of what Cue can do inside the RSVPify app. Is that right?**

No, not according to RSVPify's listing in the Claude marketplace. Cue is the assistant built into the RSVPify app, and the listing says the connector matches its range of actions: "Every action RSVPify's in-app Cue assistant can take is available here, so Claude can drive your event program end-to-end." By that description, if Cue can take an action in RSVPify, Claude can take the same action through the connector. The listing gives this parity with Cue as the reason Claude can handle an event program from one end to the other.